**`slch_` and `slws_` IDs in Claude Tag bodies and responses**

`slch_` prefixes the `id` that the Claude Tag API issues for a Slack channel, and `slws_` prefixes the one for a Slack workspace. In request bodies and responses of this beta, Claude Enterprise-only API, those are the values that `slack_channel_id` and `slack_workspace_id` hold. Slack's own IDs always appear separately there, under `slack`, as `slack.channel_id` and `slack.workspace_id`. A `wrkspc_` ID identifies a Claude Platform workspace and is unrelated to any of them.